**Old tuning on a new model**

The effort level, cost estimates, and latency targets that a team settled on for Claude Fable 5.1 were measured on that model, and its prompts and skills were written for earlier models. Claude Fable 5.2 differs in price and in some behaviors, so these should be revisited after migration. Review the instructions you carry over, measure cost and latency again, and compare effort levels on your own evals by repeating the effort sweep.